**Describing a budget spreadsheet in plain language**

A monthly budget workbook with working totals and a chart can be requested from Claude without writing Excel formulas. The October 14, 2025 Claude Cookbook Skills tutorial sends `claude-sonnet-4-6`, its default model, the income and expense amounts followed by this list:

```text
Include:
1. Formulas to calculate total income and total expenses
2. A formula for net savings (income - expenses)
3. Format currency values properly
4. Add a simple column chart showing income vs expenses
5. Use professional formatting with headers
```

The formulas and formatting are then handled by the skill loaded in that beta Messages API request alongside code execution: Anthropic's `xlsx` skill.